"Which franchise, which account, and when?" Those are the first things that a manager at a car-rental chain asks about any flagged chat, and a developer is building the lookup that answers them.

In Enterprise Frontier Safeguards (beta) on Claude Platform, flagged messages arrive in a Safety Case, a request to investigate, and each stored copy of a message is a JSON Transcript. These fields serve the lookup:

- `request.metadata.user_id`: from the `metadata` parameter that the app sent. For a Claude Managed Agents session, it holds the `sesn_...` session ID instead.
- `organization_uuid` and `workspace_uuid`: the sending organization and workspace. The latter is a UUID, not the `wrkspc_` ID, and is `null` when the message names no workspace.
- `request_time`: when Anthropic recorded the message.

A Transcript also carries `id` (the message ID), `source` (where the message came from), and `schema_version`.